Ruth, a tech lead, reads structured review results from her team's agent. Some findings say whether the problem was double-checked, others say whether it was repaired, and many say neither. She suspects data is being lost.

The gaps are expected. In the Claude Code `ReportFindings` tool (v2.1.196 or later), two optional fields appear only at certain stages. The TypeScript Agent SDK defines them as:

```typescript
verdict?: "CONFIRMED" | "PLAUSIBLE";
outcome?: "fixed" | "skipped" | "no_change_needed";
```

`verdict` is set when a verify pass ran, and inline-only reviews leave it out. A finding without a verdict therefore tells Ruth about the kind of review, not that the finding was rejected. `outcome` is set only when findings are re-reported after fixes were applied, so a first report won't include it. Her code should match the values exactly: uppercase for `verdict`, lowercase for `outcome`.